`not_attested` and `descriptive` are two results that claude.ai Security posture can give a control. `not_attested` marks a manual control, one whose result a person decides, that has no attestation (a person's recorded statement) in effect. `descriptive` means the control is not rated, and it stays unrated even when attested. It covers information-only controls, which have no recommended value, as well as controls that do not apply or could not be read.